**Q: We just sent a few test requests through the new linked workspace, and my customer says their S3 bucket is still empty. Did we break something?**

An empty bucket right after testing doesn't by itself mean the setup failed. With Enterprise Frontier Safeguards (EFS) on Claude Platform, new objects can take a while to appear in a customer's own bucket. The delay is possible on Amazon S3 and on Google Cloud Storage alike, so warn customers about it ahead of time.

Make sure the tests went through the workspace linked to that customer and carried their user profile ID. Then have the customer check the bucket again later, and hold real traffic until you've confirmed that the bucket attach took effect.